Holding the right scopes does not rule out every refusal from the Claude Compliance API. Organization settings can block the deletion of a project or file when the project belongs to the new projects experience, and the response usually includes an error code. Separately, reading a flagged message through the Safety Cases API can fail for reasons, and with messages, that differ from the scope error. In both situations the status is still 403 Forbidden.